A two-person startup building a study app has a basic math tool and a long, argued-over wish list for it. Neither founder knows which additions the agent actually misses.

The Claude Cookbook "Tool evaluation" notebook (September 10, 2025; Python, Anthropic SDK) gathers that input from the agent itself, whose prompt requires specific, actionable suggestions in `<feedback>` tags. In the sample report, the agent (loop set to `claude-sonnet-4-6`) proposed these functional improvements to a calculator tool:

- common math and statistics functions: `round()`, `sum()`, `mean()`, `std()`, `log`, `exp`, `sqrt`, `math.floor()`, `math.ceil()`
- a parameter for the decimal precision of the result
- variable assignment and multi-line operations to simplify complex calculations
- specialized calculations such as standard deviation or pH

These were suggestions, and the sample calculator did not have them. The founders can put realistic student questions in an evaluation file and compare the resulting Feedback entries with their list.